# Decision guide: connecting repositories to Claude Security by Git host

Claude Security (beta, for Claude Enterprise accounts) scans code for vulnerabilities, and what it needs in order to reach that code depends on where the repository is hosted.

| Host | What must be in place |
|---|---|
| GitHub | An administrator installs the Claude GitHub App with access to the repositories and turns on the GitHub connector in Organization settings > Connectors. An owner of the GitHub organization may need to approve the app. Users connect their own GitHub accounts to Claude. |
| GitHub Enterprise Server (GHES) | The Claude GitHub App is installed on the GHES instance, and the instance is already connected to Claude Code in the cloud. |
| Another Git provider, such as GitLab or BitBucket | You have the repository's address and an auth token. |

**Is a second GitHub app needed?** No. Claude Security relies on the same Claude GitHub App as Claude Code in the cloud, and an organization already using Claude Code in the cloud has most of the setup finished.

**Must Claude Code in the cloud be enabled?** For running fixes it is optional. Turning it on lets users run suggested fixes in the cloud, while users without it copy a prompt into their own Claude Code. The GHES connection requirement in the table still applies to code hosted on GHES.

**Where do repositories get added?** Open Claude Security from the Security icon in the left sidebar of claude.ai, or visit claude.ai/security, and click "New project". A Project is the unit of access control and billing. It accepts up to eight repositories from GitHub or other Git providers, and for each one you can optionally set a branch, a folder scope, and excluded folders.